**Overnight job over thousands of reports: do I lose citations?**

*A colleague told me citations on the Claude API are for one-off interactive requests, and that I'd have to drop them to use batch processing or caching. True?*

Your colleague is mistaken. Citations, which tie Claude's claims to passages in documents you supply, operate alongside batch processing, prompt caching and token counting. You can keep `"citations": {"enabled": true}` on your documents while using those features.

Two limits are worth knowing. With prompt caching, the source documents are what you cache; the citation blocks in responses can't be cached directly. And structured outputs are a real conflict: a request that enables citations on a `document` or `search_result` block and also sets `output_config.format` (or the deprecated `output_format`) is rejected with a 400 error.